The 2026 State of AI Agents Report found that 80% of organizations agreed their investment in AI agents had already delivered measurable financial impact. Another 14% were neutral and 6% disagreed. Agreement was highest among mid-market companies at 83%, followed by enterprises at 79% and startups and small and medium-sized businesses (SMBs) at 72%.